"Does the key have to sit in some particular data center?" The question comes from Diego, who runs a Claude-based parking-permit help bot and is staring at Google Cloud's long list of locations.

No location is mandatory. A Google Cloud KMS key for Claude's customer-managed encryption keys (CMEK) can live in any Cloud KMS location. The choice affects speed: `us-east5` and `us-central1` give the lowest latency.

Keys are created inside a key ring. If Diego already has a ring, he can reuse it and skip creating another. Otherwise, one gcloud command makes a new ring, with `<region>` replaced by his chosen location:

```bash
gcloud kms keyrings create <your-keyring-name> \
  --project=<your-project-id> \
  --location=<region>
```

Since his bot answers people in real time, Diego picks `us-east5` and uses the same value in the later commands that create the key and grant access to it.